**When the QuickDesign skill skips multi-reference**

The QuickDesign skill's multi-reference pattern for nano-banana-2 and Seedance 2.0 R2V (reference-to-video) has three stated exceptions. The first is a pure talking-head with no prop, where only the avatar selfie is passed as `@Image1` because extra references add noise. The second is a generic brand mood reference, which should not be attached as an image. The third arises when only one good photo of the subject exists; tiny, blurry or partial-body photos should not be added as filler.